**Q: How does the employment-legal plugin define "at-will", and why do our US offer letters bother to say it?**

The hiring-review skill in Anthropic's employment-legal plugin defines employment-at-will as an arrangement in which either party can terminate without cause or notice, subject to statutory exceptions. According to the skill, the concept is US-only and does not exist outside the United States. In most US states it is the default. The skill explains that offer letters often spell it out anyway in order to defeat implied-contract arguments. For that reason it tells Claude to check that at-will language is present when the hire's jurisdiction is the US, and that nothing elsewhere in the letter undermines it.